A podcast-production tool shows a green "all finished" badge whenever its agent gives up retrying. One evening an editor answers the final pending question about episode art, an error follows, and the badge appears although the transcoding script never ended.

The badge reads too much into the idle reason. In Claude Managed Agents (beta, header `managed-agents-2026-04-01`) with async tools, the agent works through scripts that call tools. An `exhausted` error (a `session.error` whose `retry_status` has the type `exhausted`) from outside a model request can come as a thread starts to run again. If it comes after the last waiting call is answered, or after the server resumes its work on a `running` thread, the idle event has `retries_exhausted` even though scripts are open.

The tool should label that state as failed with unfinished work. Those open scripts won't survive, because the server ends them all when the thread next runs.